The grading rubric for a Claude-powered grant-proposal reviewer lives in the same workspace the reviewer reads drafts from. Its developer added a firm sentence to the prompt telling Claude to ignore that rubric, and now plans to improve the app round by round against the eval.

That sentence does not protect the score. When hill-climbing on an eval, meaning running it, changing the app and running it again, ground truth belongs in the grader only. Ground truth covers reference answers, rubrics and expected outputs. The separation from the model under test has to be structural, because an instruction such as "don't look at the answers" is not a defense. The developer should move the rubric somewhere only the grading code can read, so that no prompt, tool result, openable file or mounted fixture puts it within Claude's reach.